The parsing step of `tres-tx-story`, a skill in the TRES Finance plugin for Claude Code, reads these fields from a fetched transaction:

- `identifier`: the transaction hash
- `platform`: the blockchain, such as ETHEREUM or SOLANA
- `timestamp`: the date and time
- `success`: whether the transaction succeeded
- `decodedFunctionName`: the smart-contract function called
- `fromAddress` / `toAddress`: the top-level sender and receiver
- `contract.contractName`: the smart contract involved, if any
- `classification.activity` plus `.action`: the TRES classification label
- `children[]`: the sub-transactions, each an individual token movement